**`IZoomVideoSDKShareHelper` (Zoom Video SDK for Linux)**

`IZoomVideoSDKShareHelper` is the Share Helper, returned by `getShareHelper()` on the SDK object, the `IZoomVideoSDK` made by `CreateZoomVideoSDKObj()`. According to the singleton-hierarchy guide in the video-sdk skill of the partner-built Zoom plugin (anthropics/knowledge-work-plugins), it controls your own screen share: `startShare()` begins it, `stopShare()` ends it, and `isSharingOut()` reports whether you are sharing. It does not control other users' streams. Receiving someone else's share means subscribing to that user's `GetSharePipe()`.

```cpp
IZoomVideoSDKShareHelper* share = video_sdk_obj->getShareHelper();

share->startShare();
share->stopShare();

bool isSharing = share->isSharingOut();
```